**Can the Files API serve as storage you read back from?**

Content that you upload to the Claude API can be referenced in requests, but it can't be fetched again, so keep your own copy of each original. Downloads through `GET /v1/files/{file_id}/content` are limited to outputs of skills or the code execution tool, such as a generated chart. Asking for one of your own uploads produces a 400 error. The file's metadata shows this in advance: every uploaded file has `"downloadable": false`.